A developer building a travel-planning assistant watches the agent keep searching long after it has enough hotels to recommend. Users give up before the itinerary arrives. The developer wants the agent to treat waiting as a cost, without swapping models.

Claude Platform has a prompting technique for this, called showing the model elapsed time. It consists of two changes made together: a sentence that tells the agent time matters, and a clock that reports how long the work has run. Anthropic measured it on the Claude API with Claude Opus 5.5, using this exact sentence:

```text
Time matters here: do not spend time that can be avoided, and the earlier a correct result is obtained, the better.
```

The clock is a count of whole seconds such as `[elapsed 252s]`, added before every request. The technique is a tradeoff, so answer quality can drop as time falls.